Fatima changed one startup option on the containers that run her agency's Claude coding sessions, and the shutdown estimate in the log jumped from 80 to 110 seconds. She wants to know where the number comes from.

Her containers hold runners for a Claude Code self-hosted environment (public beta, Team and Enterprise plans). The time a runner logs as `This runner needs up to` is a sum:

| Part | Seconds |
| :- | :- |
| `--drain-wait-sec`, waiting for running turns | 0 by default |
| `--session-stop-grace-sec`, terminating session processes | 5 by default |
| `--post-session-hook-timeout-sec`, running the `post-session` hook | 60 by default |
| Fixed headroom | 15 |
| `--push-outcome-on-release`, when set | 30 more |

The first four rows total 80 seconds at defaults. Fatima had set `--push-outcome-on-release`, which adds 30. A 90-second stop timeout, the supervisor's wait after `SIGTERM` before killing the runner, is now too short, so she raises it to at least 110.